**Claude talks too fast on my phone. How do I slow it down?**

Change the speed from inside voice mode, Claude's spoken-conversation feature. While voice mode is active in the Claude mobile app, tap the gear icon in the top right corner, then choose your preferred speed. The same gear is where you pick a different voice on mobile, so you can adjust both at once. If you're on an iPhone and there's no gear at the top right, check the bottom left, which is where it appears in some chats.